**Is there a built-in cap on how many pages Claude fetches?**

*I figured the Claude web fetch tool has some default ceiling, and that only successful downloads count. True?*

Neither assumption holds. The tool has no default limit, so you need to set `max_uses` in the Messages API tool definition if you want one. It restricts the number of web fetches within a single turn, and a fetch that fails uses up the allowance just like one that succeeds.

```json
{"type": "web_fetch_20250910", "name": "web_fetch", "max_uses": 5}
```

Under this definition, three failed fetches leave room for only two more in the turn. One exception exists: with Resumable Messages, in beta, a turn resumed with a resumption token can exceed `max_uses`.